Claude in Chrome began as a pilot, which Anthropic announced the year before the product's general availability in August 2026. The pilot let Anthropic test the product while it strengthened its defenses against prompt injection, meaning malicious instructions hidden in websites, emails or documents that try to trick an AI agent into acting against the user's wishes. Anthropic said that these defenses gave it the confidence to make the product generally available.